No secret shows up in the Java call below, although it verifies a Claude Managed Agents (beta) webhook signature. The parameters hold only the raw request body and the headers. The secret arrives by another route: when the Anthropic Java SDK client is built with `AnthropicOkHttpClient.fromEnv()`, it takes the value from the environment variable `ANTHROPIC_WEBHOOK_SIGNING_KEY`.

```java
client.beta().webhooks().unwrap(UnwrapWebhookParams.builder()
    .body(rawBody)
    .headers(Headers.builder().putAll(requestHeaders).build())
    .build());
```